**Decision guide: choosing a Zoom chat audience and acting on the result**

Sending chat with the Zoom Windows Meeting SDK involves three decisions, all covered in the Windows chat example of the partner-built Zoom plugin in Anthropic's knowledge-work-plugins repository.

*Who should receive the message?* The enum `SDKChatMessageType` has five values.

| Audience | Value |
|---|---|
| Everyone | `SDKChatMessageType_To_All` |
| One person, privately | `SDKChatMessageType_To_Individual` |
| A webinar panelist | `SDKChatMessageType_To_Individual_Panelist` |
| The waiting room | `SDKChatMessageType_To_WaitingRoomUsers` |
| Invalid | `SDKChatMessageType_To_None` |

*What did the send return?* The message builder, `IChatMsgInfoBuilder`, creates an `IChatMsgInfo` object with `Build()`. Passing that object to the chat controller's `SendChatMsgTo(msgInfo)` yields an `SDKError`, which the example examines in a switch.

- On `SDKERR_SUCCESS`, the message was sent.
- On `SDKERR_INVALID_PARAMETER`, the message parameters were invalid.
- On `SDKERR_NO_PERMISSION`, the app has no permission to send chat.
- On `SDKERR_WRONG_USAGE`, chat is not available, possibly because the app is not in a meeting.
- Any other code falls to a default case that prints the code.

*How much should be reset afterwards?* The builder has two reset methods. `ClearStyles()` clears all styles, while `Clear()` clears all properties. When the same builder will produce another message, for instance a private note after a message to everyone, the example's advice is to call `Clear()` between the two.